Mei edited two pages of a large documentation folder and opened a pull request. She worries that an automated check will wander through the whole repository and bury her small change under complaints about URLs she never touched.

The link-review command in the anthropics/claude-cookbooks repository is written to avoid that. The first instruction in the body of `.claude/commands/link-review.md` sets the scope and marks it as important:

```
**IMPORTANT**: Only review the files explicitly listed in the prompt above. Do not search for or review additional files.
```

The instruction has two parts. Claude is told to review only the files that the prompt names, and it is told not to go looking for others. If the prompt lists Mei's two pages, those two pages are the whole scope of the review.